Teams that want to pass a task to Claude from a channel can hand the work to @Claude, and any channel will do. The product that allows this is Claude Tag, for which Slack served as launch partner. Anthropic notes the partnership in "Re-engineering how a global enterprise builds itself," its customer case study about Salesforce.